# Retrying a Create Bundle Domain request

After a timeout or a 5xx response, a caller of the beta Claude API endpoint `POST /v1/organizations/claude_tag/bundles/{bundle_id}/domains` may not know whether the new network rule reached the Claude Tag Bundle. Resending the request settles it. If the first attempt did store the rule, which is called a Bundle Domain, the second attempt gets HTTP status 409. The endpoint's 409 code is `domain_already_exists`, which reports that the Bundle already has a rule with an identical `action` and `match`.